**`/code-review --stack` in Claude Code**

`/code-review --stack` is a form of the `/code-review` command that arrived in version 2.1.352 of Claude Code, Anthropic's agentic coding tool. It reviews a branch together with the branches it is stacked on, all in one run, and it groups the findings by branch. When `--comment` is added, each finding goes to the pull request of the branch it belongs to.

```
/code-review --stack
/code-review --stack --comment
```